To decide which HubSpot contacts belong on a triage list, the lead-triage skill of Anthropic's small-business plugin keeps those at the Lead or MQL (marketing qualified lead) stage and drops those marked Unqualified. The stage check reads the field `lifecyclestage`. The Unqualified exclusion reads `hs_lead_status`, a field that the skill also consults later to break ties between leads.